An operations analyst at a freight company, Aisha, has run the same set of shipping notes through several Claude models. She now has a long log of individual call costs and no single figure to rank the models by.

What she ran is an eval: a set of cases, each an input with an expected answer, given to every model. Two calculations turn her log into a comparison. First, she adds up what every call in one model's run cost; that total is the run cost. Second, she divides the run cost by the number of tasks the model completed, meaning the cases it got right. The result is the cost per completed task, the figure to compare Claude models on.

In Claude Academy's August 2026 demo, for instance, Claude Sonnet 5 had a run cost of $0.0984 and completed 50 tasks, giving $0.0020 per completed task.